Running server tools twice is the risk of resending a refused Claude request to another model without its fallback credit token (beta header `fallback-credit-2026-07-01`). To avoid it, the application leaves out the tokenless retry and lets the error from the last rejected retry surface, then displays the cost or asks before repeating the tools. Whether tools ran is visible in the refusal's content, where Python SDK code looks for the block types `server_tool_use` and `mcp_tool_use`.

```python
types = {block.type for block in response.content}  # the refusal
allow_no_token_retry = types.isdisjoint({"server_tool_use", "mcp_tool_use"})
```